**Q: Any practical tips from HubSpot on getting better documents out of Claude Cowork?**

Oscar Estrada, Senior AI Creative Technologist at HubSpot, described two habits. When building docs he provides multiple inputs, including Slack messages, documents, Asana tasks and anything that can be connected to Claude. What he finds most helpful is having Claude list its assumptions and ask any questions it needs before it builds the doc. His second habit applies to document types he creates multiple times: he usually makes a skill for them, which he said gets him over 80% of the way there. He also noted that Cowork makes it easy to edit docs without copying and pasting from the artifact to a separate file and back.